`permissionDecisionReason` is the explanatory text that a Claude Code `PreToolUse` hook returns with its decision, and its reader depends on the decision. On an `ask` it is shown to the person. On a `deny` it is shown to Claude, so the message should give the reason and the route to approval for Claude to pass on:

```json
{
  "hookSpecificOutput": {
    "hookEventName": "PreToolUse",
    "permissionDecision": "deny",
    "permissionDecisionReason": "Production needs an approved change ticket. Open a change ticket at https://change.example.com/new for version 4f2c9e1, wait for the release manager to approve it, then call release again with that ticket number."
  }
}
```